A DevOps lead at a large manufacturer expects to connect hundreds of workloads to Claude without static keys. Clicking through a web form for each one isn't realistic, and she wants the whole configuration handled by code.

On the Claude Platform, configuration for Workload Identity Federation (WIF) is fully programmatic for organizations operating at scale. WIF lets workloads authenticate with identities they already have and receive short-lived credentials. With its general availability on June 17, 2026, Anthropic announced new Admin API endpoints that let organizations create and update three kinds of object: issuers, service accounts and federation rules. A service account gives a workload its own identity, roles and audit trail, and a federation rule binds an external identity to a service account. Her team can create and update all three from its own scripts.